**Q: New to this. Our org never saved any Content capture checkboxes. What do Cowork sessions on people's computers actually send to our OpenTelemetry collector?**

With no saved organization selection, it depends on the device's `otlpContentCapture` managed configuration key. On current versions of Claude Desktop, a Cowork session running on the user's computer behaves like this:

- Key not set: metadata only.
- Key set to `[]`: metadata only.
- Key set to a list of categories: by default, the content in those categories, plus model response text when `userPrompts` is listed.

Older installs are the exception. On first-party deployments, some older Claude Desktop versions send user prompt text, model response text, and the `toolDetails` content (such as tool arguments) when the key isn't set. Cowork monitoring is available on Team and Enterprise plans.